Workers in the self-hosted Claude Managed Agents Compose stack run each session in a sandbox container of its own, and one chat message verifies this. Have the agent use its bash tool to run `hostname` and report the result. What comes back is the name of the container that handled the command, evidence that your own machine did not execute it directly. In the Compose stack, the prefix to look for in that reply is `cma-sandbox-`.